**Questions and answers: MCP servers missing from self-hosted Claude Code sessions**

These answers apply to self-hosted environments, a public beta on Team and Enterprise plans where a runner process on your infrastructure starts each cloud session.

**How can I tell which servers a session has?**
Start a session on the environment and ask Claude to list its MCP tools.

**My server is in the host's `.claude.json`, so why isn't it listed?**
Look at the entry's `type`. The runner discards any captured `mcpServers` entry with a `type` it doesn't recognize and writes a startup warning about it.

**The entry is valid, and the server still isn't connected. What else?**
Compare its name with the claude.ai connectors the session received. A server from the host's `.claude.json` or a repository's `.mcp.json` that shares a delivered connector's name isn't connected. Giving your server a different name lets you use both.

**Why didn't our committed `.mcp.json` load?**
Its project-scope servers are auto-approved in cloud sessions outside a project thread, but two conditions can block them. When a session has several repositories, no more than one repository's file loads. When the runner uses `--trust-workspace false`, the servers are skipped unless settings the repository doesn't commit approve them, for example `enabledMcpjsonServers` in the host's `~/.claude/settings.json`. That requires Claude Code v2.1.319 or later.

**Why does the session exit at startup with `You cannot dynamically configure MCP servers when an enterprise MCP config is present`?**
That was the behavior before v2.1.229 on hosts with an enterprise `managed-mcp.json` file. From v2.1.229, Claude Code instead skips the servers that Anthropic's control plane delivers, with a few exceptions.